Someone using Claude Code, or Claude's web, desktop, or mobile apps, on a Free, Pro, Max, or Ultra plan is using a Claude consumer product. The plan determines the outcome here, not the app: all four plans fall outside the Anthropic arrangement that avoids storing prompts and responses at rest, which is named legacy zero data retention (Legacy ZDR). Anthropic publishes a separate consumer data retention policy describing its standard retention.